**Q: Will Claude in Chrome ask me before every website it touches? I use Claude Desktop on third-party (3P) and thought tasks always prompted.**

A: It depends on the permission mode and version. Outside **Auto mode** and bypass permissions mode, Claude asks you to approve each site when it works through Claude in Chrome, Anthropic's browser extension. In Claude Desktop 19.28495.1 or later, a task in **Auto mode** uses most sites without that question, as a Code session does, so tasks don't always prompt.

Two limits hold in every mode. Claude asks before each action on a site that Anthropic rates as high-risk, and it can't use a site that your admin blocks.